Of $432.31 USD billed across 60 runs, $10.91 USD belongs to a run that Anthropic excluded because no cost was recorded alongside its result. The other 59 runs were charted using per-request billing records. They came from 20 web-research problems attempted 3 times each on August 3 to 4, 2026, apart from the 200-problem run on the same benchmark. The chart is the WideSearch cost-concentration chart in the Claude Platform guide "Optimizing for cost and intelligence."